Personal data can reach a model's training set by more than one path. A user may permit their chats and coding sessions to be used for improvement, users or crowd workers may supply data, a third-party business may provide a dataset under a commercial agreement, or the information may be publicly available on the Internet. These four paths are the ones Anthropic names as sources of training data for Claude that may contain personal data, in its explanation for consumer plans such as Free, Pro and Max.